**Where each Claude Haiku 5.5 identifier is accepted**

- `anthropic.claude-haiku-5-5` calls Claude Haiku 5.5 on Amazon Bedrock.
- `global.anthropic.claude-haiku-5-5` calls it on Amazon Bedrock (bedrock-runtime).
- `claude-haiku-5-5` calls it on the Claude API, Claude Platform on AWS, Microsoft Foundry, Claude Models on Google Cloud (Google managed), and Claude Models on Google Cloud (Anthropic managed).

Only the two Amazon Bedrock variants add a prefix to the model name.